**Estimating the prompt cost of tool use examples**

Sample calls help Claude use a tool correctly, and they take up room in the prompt. On the Claude API the samples go in `input_examples`, an array inside the tool definition. They demonstrate three things: when an optional parameter belongs in a call, which formats to write values in, and how to arrange nested inputs.

Two rules of thumb give the size. An example made of a few flat values adds about 100 prompt tokens, and an example with nested objects adds about 200.

Consider a flat tool first:

```json
{
  "name": "get_weather",
  "description": "Get the current weather for a location",
  "input_schema": {
    "type": "object",
    "properties": {"location": {"type": "string"}, "unit": {"type": "string", "enum": ["celsius", "fahrenheit"]}},
    "required": ["location"]
  },
  "input_examples": [{"location": "San Francisco, CA", "unit": "fahrenheit"}, {"location": "New York, NY"}]
}
```

Two flat examples come to roughly 200 tokens. The pair shows a call with the optional `unit` and a call without it.

Now add a user-defined ordering tool whose input nests line items and an address. Three examples of that shape add about 600 tokens, which brings the estimate to around 800 for both tools.

Some tools stay out of the sum because they cannot take examples at all. Server tools, the computer use toolset and the browser use toolset lack support, whereas user-defined tools and Anthropic-defined client tools have it. Adopting the field requires no beta header and no move to a beta namespace, since it sits on the ordinary `tools` entry.